**Registering a breakout room listener in a Zoom Windows app**

To connect an `IMeetingBOControllerEvent` implementation to the Zoom Windows Meeting SDK, three steps are needed, as the Zoom plugin's guide in Anthropic's knowledge-work-plugins repository shows in its `SetupBreakoutRoomListener()` function. First comes the controller:

```cpp
IMeetingBOController* boController = meetingService->GetMeetingBOController();
```

Next is a check that the pointer is not null, with an error logged and an early return when it is. Last, the listener object, `boListener`, is handed over through the `SetEvent` method of `IMeetingBOController`:

```cpp
boController->SetEvent(boListener);
```